Everything is configured, and a solutions architect preparing an internal demo wants to kick off the agent's very first job. The LEARNINGS.md checklist of Anthropic's archived Long-Horizon Coding Agent demo sets out the first run in this order:

1. Run `make reset`.
2. Create an issue on the target repo.
3. Add a 🚀 reaction from an account listed in `AUTHORIZED_APPROVERS`, the repository variable of approver usernames.
4. Start the workflow, with the issue's number as `<N>`:

```bash
gh workflow run "Agent Builder" --repo <GH_OWNER>/<GH_REPO> -f issue_number=<N>
```

The first step needs care. `make reset` closes issues and deletes branches in the repository named by `GITHUB_REPO`, whose Makefile default points at the original deployment repo. Unless she has overridden that value, the reset would affect the wrong repository.